Ad text for Google and Microsoft responsive search ads or for Meta ads has to stay within each platform's limits. Reviewing and writing copy that does so, while drawing on people's actual searches and on what is already winning in the account, is the purpose that the Claude marketplace listing gives for ad-copy-writer. That skill ships in Google Ads and Meta Ads Skills, a plugin by PaidSync.ai.